**`JsonValue.from` in Managed Agents vault metadata**

`JsonValue.from(...)`, from `com.anthropic.core.JsonValue`, wraps a metadata value when Java code creates a Claude Managed Agents vault (beta), the container for MCP server credentials. The wrapped value is the second argument of `putAdditionalProperty`, which is called on the nested builder `VaultCreateParams.Metadata.builder()` in the Anthropic Java SDK. The key stays a plain string.

```java
import com.anthropic.core.JsonValue;
import com.anthropic.models.beta.vaults.VaultCreateParams;

var metadata = VaultCreateParams.Metadata.builder()
    .putAdditionalProperty("external_user_id", JsonValue.from("usr_abc123"))
    .build();
```